**The Inference hooks breaker tripped, I rotated the signing secret while debugging, and the server is healthy now. Why hasn't enforcement come back automatically?**

The rotation ended automatic recovery. After the Inference hooks circuit breaker trips in a Claude Enterprise organization, Anthropic's background recovery checks against your AI security server run only while the settings stay as they were at the trip. Changing any Inference hooks setting, and rotating the signing secret is one such change, stops those checks, so the breaker won't reset by itself. With the server fixed, turn **Enforce verdicts** back on yourself.

Self-recovery also covers trips only. When a person switches **Enforce verdicts** off, enforcement remains off until someone switches it on again.